**Live traffic can't fall over because someone tweaked a prompt mid-conversation. What setting keeps compacted chats running, and how would I notice the damage?**

Set `thinking.block_binding.prefix_mismatch_behavior` to `"drop_block"`. On Claude models with preserved thinking, such as Claude Fable 5.1, thinking in turns kept after compaction stays valid only under certain conditions, including an unchanged `system` and `tools`. With `"drop_block"`, the Claude API request succeeds when one of them doesn't hold.

The response reports every dropped block in `input_transformations` with `reason: "prefix_binding_mismatch"`. Look at each entry's `path`: if it points inside a kept turn, a condition wasn't met for that turn's thinking. This is beta functionality, so send the `thinking-binding-controls-2026-08-01` header together with `compact-2026-09-04`.